The developer of an interior-design quoting tool is writing an architecture note for colleagues. One heading is still empty: which special data handling options exist on the Claude API beyond the standard retention policy, and which features work under each.

Anthropic offers three data handling arrangements for the Claude API:

- legacy zero data retention, shortened to Legacy ZDR
- HIPAA readiness
- Enterprise Frontier Safeguards, shortened to EFS ZDR, which is in beta

Coverage is decided feature by feature. Anthropic publishes a feature eligibility table that shows which API features each of the three arrangements covers. The developer can list every Claude API feature that the quoting tool calls and look each one up in that table. For usage outside all three arrangements, Anthropic's standard terms are set out in its commercial data retention policy and its consumer data retention policy.